To collect the last 4 hours of Security posture activities without storing any twice, request them oldest first and work through the pages. The query combines `activity_types[]=org_security_control_attestation_updated`, `created_at.gte={now - 4 hours}`, `order=asc` and `limit=5000`. From each `page.data`, keep only activities with an `id` you have not stored. While `has_more` is true, copy `page.last_id` into `after_id` to fetch newer activities under that ascending order, and stop once it is false. Every request in this scheduled loop goes to the Compliance API endpoint `GET /v1/compliance/activities`.